**Q: Worried about side effects: if my Claude Tag domain update contains only `match.ports`, do the entry's action and methods reset to defaults?**

They stay as they are. An update in the Claude Tag API (beta, Claude Enterprise only), sent as `POST /domains/{domain_id}`, can carry `match` by itself, `action` by itself, or both. Anything omitted keeps its stored value, and that holds for fields nested inside `match`, so `methods` and `path_patterns` survive a ports-only update. Defaults for omitted match fields apply when you add an entry. There is one exception to leaving fields out: an update that switches the entry between allow and block must send `ports`, `methods`, and `path_patterns` together with the new `action`, or it returns `400` with no error code.